**Q: Which headers does the Claude API's skill lookup call take? Short list, please.**

For the beta Get Skill endpoint, `GET /v1/skills/{skill_id}`, three headers are listed, and each one is marked optional:

- `anthropic-version`, a string
- `anthropic-beta`, an array of `AnthropicBeta` values
- `anthropic-workspace-id`, a string

Authentication is sent in addition to these and depends on the platform. On `api.anthropic.com`, the example request authenticates with `Authorization: Bearer $ANTHROPIC_API_KEY` and sets `anthropic-version: 2026-10-21`. The Claude Platform on AWS example also includes `anthropic-workspace-id`, filled with `$ANTHROPIC_AWS_WORKSPACE_ID`. None of the platform examples for Get Skill sends `anthropic-beta`.